testdino-manual-tests, a skill in the TestDino plugin from the anthropics/claude-plugins-community repository, covers six TestDino tools for manual QA test cases and suites:

- `list_manual_test_suites`
- `list_manual_test_cases`
- `get_manual_test_case`
- `create_manual_test_case`
- `update_manual_test_case`
- `create_manual_test_suite`

The first three are used to find suites and inspect existing cases, and the last three are used for edits.